A recorded strip is one of two options for an untrusted file in a running Claude conversation. The harness moves the text out of the opening message or `system` and deletes every earlier `thinking` and `redacted_thinking` block. It does this once, between tool rounds, and records it so the deleted blocks are not sent again. The other option leaves those parts as last sent and appends new versions as `tool_use` / `tool_result` pairs.